**How big is the gap in fallback credit coverage between the two ways Microsoft Foundry hosts Claude?**

Ten models versus four. Fallback credit, the Messages API beta that discounts a retry on another model after a refusal, is listed on Microsoft Foundry (hosted on Azure) for Claude Opus 5.5, Claude Opus 5, Claude Sonnet 5.6 and Claude Sonnet 5.5.

Microsoft Foundry (hosted on Anthropic) includes those four and adds six that the Azure-hosted list lacks: Claude Fable 5.2, Claude Fable 5.1, Claude Fable 5, Claude Mythos 5.2, Claude Mythos 5.1 and Claude Opus 5.6. In other words, Azure hosting has no Fable model, no Mythos model and no Claude Opus 5.6 for this feature. The status is beta under either hosting, and Microsoft Foundry has the same four beta header choices, including `fallback-credit-2026-07-01`.